**Kept turns in Claude API compaction**

"Kept turns" are the turns that follow the compaction block, the block holding the summary the API wrote under the compaction beta (`compact-2026-09-04`). They come from two places: recent turns you left out of the compaction request, and turns that arrived while the API wrote the summary in the background. The validity rules for their thinking concern you only when you send thinking blocks back to a model with preserved thinking, such as claude-fable-5-2, and keep turns after the block, your own summary or a cut.